**History cleanup and model routing in multi-turn Claude Fable 5.2 code**

Code that stores conversation turns sometimes strips out content that looks blank. With Claude Fable 5.2, that step has to leave the model's reasoning blocks alone, whether or not they contain text, and resend them exactly as received each turn. Routing code needs its own expectation: a conversation handed from Claude Fable 5.2 to Claude Fable 5.1 continues without the newer model's reasoning. Both rules concern the Messages API's `thinking` blocks.